Cainex, a startup that uses agents to read medical records and generate the codes that direct hospital billing, runs a self-improvement loop in which Claude Code revises the coding agent's instructions based on auditors' corrections. Co-founder and CTO Uriah Israel said in "The Claude Code guide for startups" (August 20, 2026) that the first version overfitted: "It would 'fix' things by encoding the specific case, and we were accumulating patches instead of getting smarter." Cainex then changed its approach to force general principles and to cap how many specifics can enter a change at all.